Each booking at a campsite network triggers a function that builds a fresh pitch-assignment assistant, with the same model and tools as last time, and then starts it working. The developer assumed that the assistant vanished once the job ended.

Agents in Claude Managed Agents are persistent. An agent, the object holding the model, system prompt and tools, is reusable and versioned, so it is created once and referenced by ID. The fix with the TypeScript SDK is to call `client.beta.agents.create` a single time during setup, save the returned `agent.id`, and hand that ID to every later session:

```typescript
// storedAgentId and storedEnvironmentId were saved during setup
const session = await client.beta.sessions.create({
  agent: storedAgentId,
  environment_id: storedEnvironmentId,
  async_tools: { type: "enabled" },
});
```

The booking function now creates only sessions, and `agents.create` stays out of the request path.